The Turf plugin, an infrastructure-as-code tool for Claude Code, needs Node 18+ on macOS or Linux and, according to its Claude marketplace listing, nothing else. Turf is downloaded the first time the plugin starts, and the engine starts on demand. The Turf component that the plugin includes runs on the user's own computer.